**Q: Some messages I pull from a local session transcript through Anthropic's Compliance API have an empty `content` array. How do I tell why?**

Look at `provenance`. On the Retrieve local session messages endpoint (GET `/v1/compliance/apps/sessions/local/{local_session_id}/messages`), a turn whose content cannot be returned has `provenance.type` set to `content_unavailable`, an empty `content`, and a `reason` string that explains the gap:

```json
"provenance": {"type": "content_unavailable", "reason": "oversize"}
```

The documented reasons are `not_captured`, `client_aborted`, `cmek_key_revoked`, `retention_elapsed`, `oversize` and `not_yet_available`. Don't treat that list as closed. Callers should tolerate unrecognized values, so give your parser a fallback branch for any `reason` it hasn't seen rather than letting it fail.